# Before and after: router versus single loop in the support-desk example

The support-desk example in Anthropic's `single-agent-loop-kit` GitHub repository ships two versions of one support agent for Tamberwick Home, an invented appliance retailer. One is the system before migration, and the other is where the full migration plan ends up.

| | Before | After |
| --- | --- | --- |
| Folder | `app/` | `single_loop/` |
| Structure | A router in front of six specialist subagents | One loop, one skill, eight tools, one subagent called as a tool, one handoff |
| Eval variant name | `baseline` | `single` |
| Extra runner option | None | `--app single_loop` |
| Repetitions | `--reps 2` | `--reps 2` |

Both versions face the same eval, a set of nineteen end-to-end tasks graded on what the agent did and what it told the customer. The runbook gives three commands, and the first can be left out when a baseline run already exists:

```bash
python3 evals/run_eval.py --variant baseline --reps 2            # skip if you ran it above
python3 evals/run_eval.py --variant single --app single_loop --reps 2
python3 ../../skill/scripts/compare.py .claude/hillclimb/support-desk baseline single
```

On reading the output, the runbook is direct: "Whatever the comparison prints is the result." It does not promise that the single loop wins. When the single loop loses a task, the instruction is to open that task's trace under `.claude/hillclimb/support-desk/single/traces/` and read it before concluding anything.

The example's README adds a caution about the left-hand column. The `app/` system exists to be audited and has its gaps left in, so it should not be copied as a starting point.